A site administrator at a stamping plant finds a new HTML file in the figures folder every production day. She already has a big dashboard with a trend panel, and she wonders whether the new file should be saved over it.

It should not. The new file is the short Operations page from the morning-plant-pulse skill in the Claude for Manufacturing plugin, and it is a second page, not a replacement. There is one HTML file per production day, named `operations-short-<site>-<day>.html` and written beside the figures. The Operations Command Center dashboard stays exactly as it is: one per site, updated in place, trend panel included.

The short page's footer says so: "The full Operations page is separate; keep both." The short page never tells anyone to save over the full page, so she keeps the dashboard and the daily files side by side.